A procurement officer at a university wants to compare how many people hold a Claude seat, how many have yet to accept an invitation, and how many really use it.

Each daily entry (`AnalyticsSingleDayActivitySummary`) from the Claude API's Get Activity Summaries endpoint, `GET /v1/organizations/analytics/summaries`, has these counts:

- `daily_active_user_count`: users with token consumption on the requested day
- `weekly_active_user_count`: the same in the 7-day rolling window
- `monthly_active_user_count`: the same in the 30-day rolling window
- `assigned_seat_count`: seats currently assigned to members
- `pending_invite_count`: pending invitations to join the organization

Active here means token consumption. The seat and invite counts are null when the response is scoped to an RBAC (role-based access control) group, so he leaves the filter off. The call needs a Claude Enterprise plan and an API key with the `read:analytics` scope.